**The compiler rejects a parameter that isn't in the SDK's types. Can I still send it?**

*I want to pass an undocumented field to `client.messages.create`. Even if I silence TypeScript, won't the SDK throw when it checks the request?*

It won't, because the Anthropic TypeScript SDK (`@anthropic-ai/sdk`) doesn't validate at runtime that a request matches its type. To get past the compiler, put a `// @ts-expect-error` comment directly above the undocumented parameter:

```typescript
const client = new Anthropic();

await client.messages.create({
  max_tokens: 1024,
  messages: [{ role: "user", content: "Hello, Claude" }],
  model: "claude-opus-5-6",
  // @ts-expect-error baz is not yet public
  baz: "undocumented option"
});
```

Here `baz` stands in for your field. This technique has limits on other calls: extra parameters are silently dropped on `DELETE` requests and on methods that have no query or body parameters of their own.